**Q: Some applicants leave out key details, like which certification they hold. My understanding is that the screener sets them aside for follow-up and doesn't reject them. Correct?**

Correct. In the hiring-screener skill of Anthropic's small-business plugin, a dash marks a criterion the resume doesn't address. A candidate with dashes on must-have or heavily weighted criteria goes into a "cannot assess" band instead of the rejection pile, since a two-line email usually settles it:

```
Hi Marcus — quick question before we go further. Does your EPA 608
certification cover Universal? Wasn't clear from your application.
Thanks, Ray
```

The skill's fair-screening reference says, "People who are bad at resumes are not bad at the job," and argues that this band is where a small business out-hires a company with an applicant tracking system.